**I've been parsing model output for years. Right now I ask Claude to approve or reject a request in prose and pull the verdict out with a regex. Anything wrong with that?**

That regex is a clear signal that the decision should be a tool call. Whenever you parse free-form text to recover structured intent, the structure belongs in a tool schema instead. With tool use in the Claude API, you would define a tool whose schema includes the decision as an input. Claude's call then reaches you as a `tool_use` block with a JSON object of arguments, and your code reads the verdict from those arguments without matching patterns in sentences.